`/btw` is the Claude Code command for asking a side question about your current work without adding to the conversation history. In the chat panel of the Claude Code VS Code extension, it opens a side question panel, whereas the terminal shows a dismissible overlay. You ask your follow-up questions inside that panel. The extension must be at v2.1.227 or later.

```
/btw what was the name of that config file again?
```